Port 8400 on `127.0.0.1` is where clients find the quickstart stack for self-hosted Claude Managed Agents, so `ANTHROPIC_BASE_URL` is set to `http://127.0.0.1:8400`. Kubernetes users set that variable and `ANTHROPIC_API_KEY` as well, and leave their port-forward running. On the quickstart stack, a short pipeline prints the value for `ANTHROPIC_API_KEY`:

```bash
grep '^CMA_SERVER__API_KEY=' .env | cut -d= -f2
```

Run it in the directory where `.env` is stored. The line that it matches is the one for the server API key, `CMA_SERVER__API_KEY`.